**Default timeouts in the Anthropic Go SDK?**

*I haven't configured any. What applies, and will a long stream get cut off at some total length?*

Two default limits of 10 minutes apply, and both are counted per attempt at a request. A non-streaming Messages request attempt times out after 10 minutes. Separately, for every request to the Claude API, the SDK's default HTTP client waits no longer than 10 minutes for the response headers to arrive.

Neither of those limits caps how long a stream runs in total. If you want a ceiling on the whole call, pass a context that has a timeout. Streams do have a different default limit based on silence: one that has started fails after 5 minutes with no data.